**Q: The assessment JSON from the anthropics/healthcare Prior Authorization Review skill lists DENY as a possible decision. So out of the box it issues denials, correct?**

No. The `recommendation` section of `waypoints/assessment.json` does allow APPROVE, DENY or PENDING as the decision, alongside a HIGH/MEDIUM/LOW confidence level, a 0-100 `confidence_score`, a rationale, a `criteria_met` count in N/N form and the documentation gaps. The skill's README says, however, that in default mode the AI recommends only APPROVE or PEND and never DENY, with the decision logic configurable in rubric.md. The README also says these are draft recommendations that require human review before they become final.

```json
"recommendation": {
  "decision": "APPROVE/DENY/PENDING",
  "confidence": "HIGH/MEDIUM/LOW",
  "confidence_score": 0-100,
  "rationale": "...",
  "criteria_met": "N/N",
  "gaps": [{"what": "...", "critical": true/false, "request": "..."}]
}
```